**Q: Was Block's goose agent designed from day one as a company-wide data tool?**

No, it started much smaller. Block first built codename goose as an AI coding assistant. Bradley Axen, Principal Data and Machine Learning Engineer at Block, said in Anthropic's case study that it began as a simple tool, a basic feedback loop, to help his team write better code. Block quickly saw that its potential reached far beyond software development. Coding remained a heavy use, though: Axen said "90% of my lines of code are now written by goose." He gave two reasons, that he wants to use the tools he is building and that the tool had become that effective.